**We'd like admins to paste a ticket number into the attestation comment so our script can join Security posture data to the tracker. Any catch?**

The catch is that your script will never see the comment through the Compliance API. The endpoint for current Security posture results returns no comments. An Activity Feed activity never includes the comment and doesn't even indicate that one exists, so neither route gives you a ticket number to join on.

The comment itself comes from the Security posture page in claude.ai. When someone attests, meaning that they record how the organization stands on a control, the page can ask a question and sometimes requires an answer. That answer is stored with the attestation as its comment, with a limit of 2,000 characters.